A long-running session can reach its subagent ceiling even when few subagents are working, since idle ones still take up a place. Archiving finished threads is the way to make room for additional ones. The ceiling in question is the cap of 25 child threads per session, which applies to multiagent sessions in the Claude Managed Agents beta.